While debugging an invoice-reading app, Kenji decided that the parsed result from Claude was not enough and that he wanted to inspect the raw response. He had been routing traffic through a local proxy to look at it, which was clumsy to set up on each teammate's laptop.

Kenji's app is written in C# and uses the Foundry client from `Anthropic.Foundry`, the Foundry package of the Anthropic C# SDK. The feature to reach for is `WithRawResponse`. Version 0.4.0 of the package, released on 2026-01-14, added support for `WithRawResponse` in the Foundry client. His project file still references 0.3.0, the release before that support arrived, so he needs to update the package reference to 0.4.0 before trying `WithRawResponse` on his Foundry client.